**Fingerprints disagree after an upload: which row to touch**

Say an Owner has just added your `ca.crt` to a Claude Enterprise MCP tunnel, and the full fingerprint on the new row isn't the one you printed locally. Only the new row should be revoked, and then the Owner adds the file a second time. Other rows stay as they are, since one may be a certificate authority (CA) that the tunnel currently uses, and revoking a CA in use makes requests fail.